# The states of a Claude Developer API key

After it is created in the Claude Console, a Developer API key, the secret sent with requests to Claude, can be stopped in two ways from the API keys page (`platform.claude.com/keys/api-keys`). The two differ in whether you can go back.

**Disable** is the reversible action, and **Re-enable** turns the key on again. That return path has a condition: while the organization's **Allow creating new API keys** setting is off, a disabled key can't be re-enabled. **Delete** is permanent.

The Admin API, which organization admins can use to automate key management, reports the result in each key's `status` field:

| What happened in the Console | `status` |
| --- | --- |
| Disabled | `"inactive"` |
| Re-enabled | `"active"` |
| Deleted | `"archived"` |

The last row matters for inventory scripts. Deleting a key doesn't remove it from List API Keys; the entry stays, marked `status: "archived"`. A script that counts every returned entry as a usable key will overcount.

Disabling and deleting both depend on someone acting. Two other controls reduce the damage from a leak in advance. An expiration, chosen when the key is created and fixed from then on, limits how long a leaked key stays usable. Once it passes, requests return a 401 `authentication_error`, and the expired key can only be deleted. IP allowlisting, which is in beta, limits where a leaked key works.